**Startup dialogs with `--dangerously-load-development-channels`**

Starting Claude Code with `--dangerously-load-development-channels` to load a custom channel (a research preview feature: an MCP server that pushes events into the session) brings up dialogs before the session opens, in this order:

1. **Folder trust**, shown when neither this folder nor one above it is trusted. Choose the option that starts with **Yes**.
2. **Project server consent**, shown in the first session after the server is added to a project-level `.mcp.json`. Choose **Use this MCP server**.
3. **Development channels warning**, listing the channels being loaded. Choose **I am using this for local development**, or **Exit** to quit.